A disagreement can turn up midway through upgrading the Anthropic Python SDK from 0.x to 1.x: `MIGRATION.md` in the `anthropics/anthropic-sdk-python` repository describes a change one way, and the executable upgrade instructions shipped with the claude-api skill describe it another way. The repository guide wins. This rule holds for Anthropic SDK major-version upgrades in general, and the side that yields is the skill's bundled `{lang}/claude-api/sdk-upgrade.md`, where `{lang}` is the SDK language.